Zoom webhooks and WebSockets cannot be dynamically subscribed to for a single meeting, warns the Zoom plugin's guide "Retrieve Meeting Details and Subscribe to Events". Both are configured at app creation time in the Zoom Marketplace portal, and both receive events for all meetings in the account. The guide, part of a partner-built plugin for Claude, therefore leaves it to your code to filter events by meeting ID.